**Should I add the main Managed Agents beta to memory calls, just so it's explicit?**

*I like spelling things out. My plan is to pass `managed-agents-2026-04-01` on my `client.beta.memory_stores` calls, since Memory Stores are part of Claude Managed Agents.*

Leave it off, because adding it turns a valid request into an error. Memory Stores have a beta header of their own, `agent-memory-2026-07-22`, and the Anthropic SDK already sets it on every `client.beta.memory_stores.*` call. If you pass `managed-agents-2026-04-01` on top, the request carries both headers, and a memory store request with both returns a 400. The correct SDK usage is to pass no beta value at all on these calls. One nearby call differs: attaching a memory store to a session is a session call, which still uses `managed-agents-2026-04-01`.